The panes in Claude Code Desktop, the Code tab of the Claude desktop app, are the chat, diff, terminal, file, and browser areas of the workspace. Each can be dragged into whatever layout you want. The terminal opens with the shortcut ``Ctrl+` `` (Control and the backtick key) and lets you run commands alongside your session. Clicking a file path opens that file. A Pro, Max, Ultra, Team, or Enterprise subscription gives access to the Code tab.